A junior platform engineer at a publishing house is asked to look up the Claude Code configuration of the editorial-systems team. She drafts a URL ending in the team's friendly name, then wonders what actually belongs in that spot.

Get RBAC Group Claude Code Managed Settings, in the Claude API, takes a single path parameter, `rbac_group_id`. It is a string holding the ID of the RBAC Group whose Claude Code managed settings she wants, and such IDs are prefixed `rbac_group_`. A filled-in path looks like this:

```
GET /v1/organizations/claude_code/managed_settings/rbac_groups/rbac_group_012rppKaSVsmTo6NqRDXQXNF
```

She swaps the team name for the group's ID. The call also needs the header `anthropic-beta: ce-claude-code-managed-settings-2026-10-06` and an organization-level Admin API key with the `read:claude_code_managed_settings` scope. The Claude Code Managed Settings API is in beta and open to Claude Enterprise organizations only.